How much detail moves Claude Sonnet 5 off its default look? One desktop landing-page prompt covers mood, layout, type, buttons, and color. The mood is cold and monochrome, without bright accents. Content sits in a centered max-width container divided into clear horizontal sections with generous margins. Lettering is square, angular, sans-serif, and widely spaced. Buttons stay flat and change only subtly on hover. Colors are restricted to #E9ECEC, #C9D2D4, #8C9A9E, #44545B, and #11171B. A brief like this is a concrete design spec, which Claude Sonnet 5 follows precisely.